**Claude for Financial Advisors**

Claude for Financial Advisors is a suite that Anthropic released for financial advisors. It combines connectors, which link Claude to the custodians, portfolio platforms, CRMs and planning tools advisors depend on, with workflow skills tailored to an advisor's daily work. Anthropic designed it to help with research, prep and documentation tasks, the work that occupies an advisor's time and keeps the advisor from client-facing work.